Salesforce is described in Anthropic's customer case study as a company that was early to embrace AI. The study gives three examples. Salesforce rebuilt how it develops software with Claude Code, it extended Claude to teams beyond engineering, and it launched Agentforce, a product meant to help organizations build, deploy, and govern trusted AI agents.